Five directors live in five cities, and the executive assistant collecting their approvals cannot pass one sheet of paper among them. She asks whether each can sign a separate copy, perhaps electronically.

The consent template in the `/written-consent` skill, part of the corporate-legal plugin in Anthropic's claude-for-legal repository, closes with language on this point:

```
This Written Consent may be executed in one or more counterparts, each of
which shall be deemed an original and all of which together shall constitute
one and the same instrument. Electronic signatures shall be deemed original
signatures for all purposes.

[SIGNATURE BLOCKS — one per required signatory]

_______________________________
[Director Name]
[Title, if applicable]
Date: _______________
```

Counterparts are the separately signed copies, which together form one instrument. The signature block repeats for each required director or committee member, with name, title if applicable, and date. The skill also tells Claude to research which signature forms are valid in the company's state of incorporation.